`BetaAPIKey` is the object that the Claude API's beta Update API Key endpoint (`POST /v1/organizations/api_keys/{api_key_id}`) returns. The example response with HTTP status 200 has eleven fields: `id`, `created_at`, `created_by`, `expires_at`, `key_type`, `name`, `partial_key_hint`, `principal`, `scope`, `status` and `type`. In that example `type` has the value `"api_key"`, `name` is `"Developer Key"` and `status` is `"active"`.